Orchestrator-style delegation on the Claude Platform puts a frontier model in charge of the loop while lower-cost worker models do the bulk work. Anthropic's measurements found it ahead in just two situations. One was routine work with a long cost tail, tested on an easy slice of BrowseComp using earlier models. The other was work too large for one context window, tested on an internal defect-search benchmark. No other measured situation favored delegation.